# Decision Guide: A Pre-Built Skill or a Custom Skill for Claude?

Claude can use two kinds of skills. Anthropic provides pre-built ones, including Excel, PowerPoint and PDF. An organization can also author custom skills, which are expertise packages that teach Claude that organization's workflows, domain knowledge and best practices. The questions below show when a custom skill fits.

**Does your team have a methodology of its own?** A custom skill codifies it. A finance group with a particular approach to ratio analysis can capture that approach in a skill.

**Must the same standards apply every time?** A custom skill keeps them consistent across all interactions. Company brand guidelines are a typical case.

**Is the work a chain of steps?** Custom skills automate complex workflows by linking multi-step processes together.

**Is the method proprietary?** A custom skill keeps such methods secure, and skills remain private to the organization that created them.

**Will the guidance change, or be used alongside other guidance?** Custom skills have version control, so you can track changes and roll back if needed. They are also composable, meaning that several skills can be combined for a complex task.

If the need is work with Excel, PowerPoint or PDF files and none of these questions apply, look first at Anthropic's pre-built skills.

## Is a beta header needed to manage skills?

No, not for `client.skills` in Anthropic Python SDK 2.x. The Claude Cookbook notebook "Building Custom Skills for Claude" (published October 15, 2025) describes the Skills API as generally available in that SDK version, so an ordinary client is enough:

```python
import os
from anthropic import Anthropic

API_KEY = os.getenv("ANTHROPIC_API_KEY")
client = Anthropic(api_key=API_KEY)
```